**After a context reset, how can Claude find out what earlier sessions changed, and back out a bad change?**

Keep the project in git and send Claude to it. The commit history records what has been done, and git's checkpoints are states that can be restored if later work goes wrong. Claude's latest models do especially well at using git to carry state from one session to the next. Make reading the history part of the startup prompt for each fresh context window, together with the agent's state files:

```text
Review progress.txt, tests.json, and the git logs.
```

Here `progress.txt` holds freeform notes on progress, and `tests.json` holds the tests with their statuses in a structured format.